**Got a link from our software vendor to apply for Enterprise Frontier Safeguards. Where does it go, and can we expect an answer this week?**

Don't plan on an answer this week. Anthropic reviews every application, and that review can take several weeks.

The link opens the Verification Portal, the site where organizations apply to Anthropic's programs. One wording difference may confuse you there: the portal refers to your vendor as a "platform" or a "partner." The application, which covers zero data retention or Enterprise Frontier Safeguards (in beta) for the Claude requests you send through the vendor's product, is intended for established organizations that Anthropic can verify from public records.